**Controlling whether the agent can write, and what it is told**

Attaching a memory store (beta persistent storage for text documents) to a Claude Managed Agents session raises two questions. May the agent change the store? It may unless you say otherwise, since the default is `read_write` and the alternative is `read_only`; this is the `access` setting. Does the agent need direction particular to this session? Up to 4,096 characters of it fit in `instructions`. Neither setting is required, and C# and Go developers write them as `Access` and `Instructions`.